**Why job costs stay raw until the owner supplies a rate**

Errors that push every job margin the same way are the hardest to spot, and a guessed burden rate (a multiplier added to raw wages when costing jobs) produces exactly that pattern, because each margin depends on it. Applying a standard multiplier just so job costs look complete is therefore ruled out. Raw wages get allocated and marked as raw, and the owner is asked a single time for the real rate, which is then remembered. Anthropic's Small Business plugin gives Claude this procedure in its payroll-prep skill.